**How much scaffolding does a first Claude call need in Java? I'm bracing for several files and a config class.**

One file, `QuickStart.java`, holds the code, and all the logic sits in `static void main()`. With the Anthropic Java SDK there are three statements before you print: create the client with `AnthropicOkHttpClient.fromEnv()`, build the params, and send them.

```java
import com.anthropic.client.okhttp.AnthropicOkHttpClient;
import com.anthropic.models.messages.Message;
import com.anthropic.models.messages.MessageCreateParams;
import com.anthropic.models.messages.Model;

static void main() {
    var client = AnthropicOkHttpClient.fromEnv();

    var params = MessageCreateParams.builder()
        .model(Model.CLAUDE_OPUS_5_6)
        .maxTokens(1000)
        .addUserMessage("Name four uses for baking soda.")
        .build();

    Message message = client.messages().create(params);
    for (var block : message.content()) {
        block.text().ifPresent(textBlock -> IO.println(textBlock.text()));
    }
}
```

The Claude API quickstart requires JDK 25 or later, plus a Gradle or Maven build file. The file usually goes in `src/main/java/`.